# Design note: network paths between Claude Code and a firewalled GitHub Enterprise Server

**Context.** An organization on a Team or Enterprise plan, the plans that support GitHub Enterprise Server (GHES) in Claude Code, runs its self-managed GitHub instance behind a firewall and wants developers to use cloud sessions.

**What a session does.** A cloud session clones the repository from GHES and pushes its changes back to a branch. Developers follow its progress at claude.ai/code.

**Option 1: Anthropic-hosted sessions.** Claude has to reach the GHES instance from Anthropic infrastructure to clone repositories and post review comments. With a firewall in front of the instance, Anthropic's outbound IP addresses go on the allowlist.

**Option 2: sessions in a self-hosted environment.** These sessions clone from inside the organization's network by default. That moves the clone, but it doesn't remove the need for access from Anthropic. Some hosted flows run on Anthropic's side before a session begins, and the repository picker is one of them. The GHES instance therefore has to stay reachable from Anthropic infrastructure under this option too.

**Decision.** Reachability from Anthropic is required either way, so the firewall allowlist is part of the plan whichever option is chosen.

**One-time setup path.** The connection relies on a GitHub App on the GHES instance, which an Owner sets up once. The guided flow creates the app by redirecting the browser to GHES. If the network configuration blocks that redirect, the Owner clicks **Connect** or **Add instance**, picks **Add manually** in place of **Set up automatically**, creates the app on GHES with the required permissions and events, and enters its details in the form.